The board of a regional nonprofit meets soon, and its chief of staff has far more material than the directors have time to read. She needs a short set of slides that helps them decide things, shows what could go wrong and makes clear what happens next. The skill for this job is executive-board-update-deck, part of the Presentations & Slides Design - Automations.app plugin in the Claude marketplace. According to the plugin's listing, the skill prepares concise executive and board review presentations with decision-focused metrics, risks and follow-through. Those three elements match her needs: numbers that bear on decisions, the risks, and the follow-up. The skill is one of 23 that the listing claims for PowerPoint, Google Slides and other decks, and she can get the plugin through "Add to Claude" on its marketplace page.